**Access token for flagged messages (Claude Platform)**

The access token for flagged messages is the credential that Claude Platform requires for Safety Cases API message reads, which are requests to read a flagged message. It must carry the `flagged_messages:read` scope, and the user or service account behind it must have the admin role. Verify both conditions when a read returns 403. A Developer API key is no substitute: using one for a message read returns a 404 error.